gofmt is the code formatter used in anthropics/anthropic-cli, the GitHub repository of `ant`, the official CLI for the Claude Platform. The repository's `CONTRIBUTING.md` calls it "the standard gofmt code formatter" and shows contributors a script in the `scripts` directory for applying it:

```sh
$ ./scripts/format
```